**Picking the summary by block type, not by position (Python)**

A summarization function needs to hand back text, while the Anthropic Python SDK delivers a response whose `content` consists of typed blocks. The legal meta-summarization example, which merges chunk summaries with Claude Opus 5.6 (`claude-opus-5-6`) by default, doesn't index into a fixed position. It goes through the blocks in order, passes over any whose type isn't "text", and stops at the first one that qualifies. With `response` as the result of `client.messages.create`, the function's closing line does this with `next()`:

```python
return next(block.text for block in response.content if block.type == "text")
```